# Local runs and CI runs of the Claude Agent SDK for Python e2e tests

The end-to-end (e2e) tests in anthropics/claude-agent-sdk-python can be started by a developer at a terminal or by the repository's continuous integration (CI) workflow. The two routes differ in what triggers them and in where the Anthropic API key comes from.

| | Local run | CI run |
|---|---|---|
| Trigger | A pytest command typed by the developer | A push to `main` (via GitHub Actions) or a manual workflow dispatch |
| Origin of `ANTHROPIC_API_KEY` | Exported in the shell | GitHub Secrets |

A local run needs the development dependencies, which one command installs, and it offers a choice of scope:

```bash
# development dependencies
pip install -e ".[dev]"

# all e2e tests
python -m pytest e2e-tests/ -v

# only tests with the e2e marker
python -m pytest e2e-tests/ -v -m e2e

# one test, selected by path and name
python -m pytest e2e-tests/test_mcp_calculator.py::test_basic_addition -v
```

On either route the tests make actual API calls to Claude, and the e2e-tests README warns that these calls incur costs based on the user's Anthropic pricing plan. It also gives a sense of scale. A test typically uses 1-3 API calls, the prompts are kept simple to minimize token usage, and the complete suite should cost less than $0.10 to run. That figure is the README's expectation for the whole suite.